**Who picks up a flagged case?**

A newsroom's engineering group runs a research assistant for reporters on Claude's most capable models, with encrypted request data written to its own bucket. While drafting the runbook, a developer reaches an open question: when automated checks flag some activity, who looks at it?

Under Enterprise Frontier Safeguards (EFS), the beta Zero Data Retention offering on Claude Platform, the newsroom does. Anthropic runs automated safety monitoring, and the flagged cases it finds are called Safety Cases. Anthropic sends them to the organization, which receives, investigates and responds to them. Anthropic Human Review is always off with EFS, so reviewers at Anthropic don't do this work. The runbook should name the people at the newsroom who take in each Safety Case, look into it and respond.